Someone who wants secure access to Autodesk's help documentation from within Claude can find a plugin for that purpose on the Claude marketplace (claude.com). It rests on an MCP server, named the Autodesk Product Help MCP Server, that links AI agents to Autodesk's official product documentation. The marketplace lists this plugin under the name Autodesk Product Help.